The page where Jonas manages teams in Claude has become slow to load. He is a systems administrator at an airline, and when he connected Entra ID he pushed the entire directory: mailing lists, office locations and long-finished projects included.

That full push is a likely cause. With SCIM group sync on Claude Enterprise, syncing all identity provider (IdP) groups can slow page loads in the Groups section. The guidance is to push only the groups actually intended for role-based access control (RBAC) or for spend limits.

The selection happens in the IdP. Jonas lists the groups that he assigns to custom roles or gives spend limits, and he pushes only those. When he then clicks "Check for updates" in Organization settings > Groups, he selects Groups only, because syncing Members can affect provisioning and member access.